**One agent with both bash and your own function**

Some tasks need built-in tools plus a function that only your application can run, for example looking up a package version and then computing a date difference in bash. Claude Managed Agents handles this by listing the prebuilt toolset and a `custom` tool side by side, then passing the list to `client.beta.agents.create` in the Python SDK (`MODEL` and `BETAS` are your own model and beta values):

```python
tools = [
    {"type": "agent_toolset_20260401"},
    {
        "type": "custom",
        "name": "get_latest_version",
        "description": "Return the latest released version of a package on the internal registry.",
        "input_schema": {
            "type": "object",
            "properties": {"package": {"type": "string"}},
            "required": ["package"],
        },
    },
]
agent = client.beta.agents.create(
    name="release-notes-helper",
    description="Looks up a package version and reports on it.",
    model=MODEL,
    system="You are concise. Use tools when they help.",
    tools=tools,
    betas=BETAS,
)
print(agent.id, agent.version)
```

Read `agent.id` and `agent.version` from the result to identify what was created.